An engineer who runs desktop security for a logistics company has long assumed that an AI might notice a bug in a browser but could not use it to escape the browser's isolation. Anthropic's cybersecurity solutions page says this assumption has expired. According to Anthropic, the most capable AI models of a year earlier could spot security flaws but could not reliably exploit them. In the wrong hands, Anthropic says, they now can, and not just in simple software.

The specific example is Claude Mythos Preview, which Anthropic calls the first model to consistently break through the sandbox protections that modern browsers and operating systems rely on. A sandbox is a wall that confines running code. Other frontier models, by Anthropic's account, still stopped at that wall. Anthropic concludes, "Defenses built on last year's assumptions are already behind."